# Does the VistaPrint plugin match your need? A decision guide

VistaPrint's listing in the Claude marketplace describes who the company serves and what it can help produce. The four questions below compare a business's situation with those claims, all of which are VistaPrint's as stated in the listing.

**Is the business small, with an idea to put into print?** Small businesses are the audience that the listing names. It says VistaPrint helps them transform ideas into custom printed products, using digital tools that it calls easy to use together with expert design support.

**What sector is it in?** Food & Beverage is named, as are Retail and the group Health, Wellness and Beauty. A business outside those three is still covered by the description, which extends to "something else".

**What kind of item is wanted?** The examples given are custom t-shirts, storefront signs, premium packaging and marketing materials. They mark out a range within what the listing calls "everything your business needs".

**What is the occasion?** Three purposes are described:

- When an event is coming up, VistaPrint says it can help the business prepare with signage and displays.
- For employees and customers, it offers help creating gifts and giveaways.
- To outfit a team, it points to custom apparel such as branded t-shirts, polos, sweatshirts and jackets.

As an example, a small retail shop that wants a storefront sign and branded polos for its staff matches a named sector, a named item and a named purpose.